# Code review: theming a card in an MCP App for Claude

The change under review styles a card in an MCP App, a widget that Claude shows in a sandboxed iframe. The app already calls `applyDocumentTheme` and `applyHostStyleVariables` from `@modelcontextprotocol/ext-apps`. The submitted CSS and the UI resource's metadata (TypeScript) look like this:

```css
.card { border: 0.5px solid #141413; border-radius: 8px; }
[data-theme="dark"] .card { border-color: #faf9f5; }
```

```ts
_meta: {
  ui: {
    csp: { resourceDomains: ["https://assets.claude.ai", "https://fonts.example.com"] },
  },
},
```

**Comment 1: drop the dark-mode selector.** Claude's tokens are defined with CSS `light-dark()`. Since `applyDocumentTheme` sets `color-scheme` on the root, any `--color-*` variable already yields the light or dark value that fits, so the `[data-theme="dark"]` rule is unnecessary once the border uses a host variable. Suggested replacement:

```css
.card {
  border: var(--border-width-regular, 0.5px) solid var(--color-border-primary);
  border-radius: var(--border-radius-md, 8px);
}
```

The old `0.5px` and `8px` remain as fallbacks, while Claude supplies the width, color and radius.

**Comment 2: remove the public font CDN.** `https://fonts.example.com` was added only to fetch a third-party typeface, but `resourceDomains` in the Content Security Policy (CSP) allowlist grants more than font loading. Each origin in it is also added to `script-src` and `style-src`, so this CDN would be allowed to serve executable code to the widget. The list is for origins trusted to that degree. Bundling the typeface into the widget is preferable, and it makes the extra entry unnecessary. `https://assets.claude.ai` stays, because `applyHostFonts` needs it to load Claude's font files.